Company/Product Overview is the first of five parts in the analysis framework of `/competitive-analysis`, a slash command in the research-agent demo of Anthropic's anthropics/claude-agent-sdk-demos repository. It has three bullets. The first asks what the company does and what its core value proposition is. The second covers the target market and customer segments. The third covers company size, funding and key milestones.